**Our team ships services in five languages. Is automatic tool schema generation only a Python thing in the Claude SDKs?**

No. The Tool Runner, a beta feature of the Claude SDKs, builds each tool's JSON Schema for you in several languages, and each one derives it from something native to that language:

- Python: your function signatures
- TypeScript: Zod schemas
- Java: annotated classes
- Go: `jsonschema` struct tags
- Ruby: `BaseTool` subclasses

With any of these you describe the tool in code and skip the raw `input_schema`. PHP differs: its `BetaRunnableTool` wraps a run closure around a schema that you write by hand. Raw schemas are also what you use with the manual approach or with an SDK that has no tool runner support.